`review-responses/` is where your team answers a Safety Case in Enterprise Frontier Safeguards (beta). A Safety Case is Anthropic's request that you investigate a set of messages, and it arrives as JSON at `review-cases/<id>.json` in your Case bucket. Transcripts come with it, but only for messages that Anthropic has a copy of. After investigating, a reviewer writes a response file to that same bucket. Anthropic then does the closing. These paths are for Amazon S3; a Google Cloud Storage bucket set up with the Claude Console's Terraform file puts an organization ID folder in front.